**Other end customers of a promptable offering**

"Other end customers" are those of your own customers who use a promptable offering built on Claude but aren't eligible for Enterprise Frontier Safeguards (EFS). A promptable offering can extend EFS only to eligible end customers, so this group doesn't receive it. Service itself remains possible: you can keep serving them with standard data retention and human review in place of EFS.